Every analyst on one team lays out the peer comparison differently, and the head of research wants a single layout. The initiating-coverage skill's Task 3 workflow in Anthropic's financial-services repository labels its comparable companies table "MANDATORY FORMAT".

The columns are company, ticker, market cap ($B), EV/Revenue LTM and NTM, EV/EBITDA LTM and NTM, P/E NTM, revenue growth and EBITDA margin, where EV is enterprise value. Each peer gets one row, and the target company gets its own row set apart below the peers. A mandatory statistical summary follows. The table closes with a note that dates the market data, defines the abbreviations and names the sources:

```
Note: Market data as of [Date]. LTM = Last Twelve Months. NTM = Next Twelve Months.
Source: FactSet, company filings, [Analyst] estimates.
```